A `WorktreeCreate` hook extends Claude Code's edit isolation to version control systems other than git. With git, Claude moves a background session into its own worktree before editing files. Once the hook is configured, Claude isolates a background session's edits the same way under the other system. If the hook fails in a directory that isn't a git repository, Claude skips isolation for that directory and edits the working directory in place.